**Reviewing all feedback on a Claude deck or design in one place**

Going from marker to marker on a Claude Slides deck or a Claude Design design opens comments one at a time. A combined list is also available, and pressing Return (Enter on Windows) on any of its rows takes you to the matching comment. To get there by keyboard, Tab through the artifact panel's header to the button beside "Comment," which is named "More comment options." Open it and pick "Show all comments."